Rui, a freelance web developer, likes to know something about who stands behind a tool before he adds it to Claude. He has found a plugin for working with Sentry from the command line, and he asks himself whether anyone has checked who published it.

The plugin is Sentry CLI, and its listing in the Claude marketplace has a field called "Developer tier", which reads "Verified". The listing explains the label in one sentence: "Verified plugins come from developers whose identity Anthropic has verified." That wording concerns the developer's identity, so Rui can read the tier as saying that, according to the listing, Anthropic has verified the identity of the developer behind Sentry CLI. For more detail on the tier, he can follow the "Learn more" link that sits beside the explanation on the same page.